# How to run the privacy-legal policy monitor on a weekly cycle

The `policy-monitor` skill belongs to the privacy-legal plugin in Anthropic's claude-for-legal repository. In sweep mode it scans a configured outputs folder for saved privacy impact assessments (PIAs), data processing agreement (DPA) reviews and triage results, and compares the practices they approve with the privacy policy.

**1. Create the recurrence yourself.** The skill recommends a weekly run, prompted by a recurring reminder in a calendar, task manager or CI system that you already use. Scheduled execution needs a scheduled-tasks integration, and the plugin does not bundle one.

**2. Save the team's work to the configured folder.** Nothing in the skill enforces saving. A PIA that never reaches the folder is invisible to the sweep.

**3. Run the command with no argument**, which selects sweep mode:

```
/privacy-legal:policy-monitor
```

**4. Let the sweep record its own date.** Every run updates **Last policy sweep** under `## Outputs` in this file:

```
~/.claude/plugins/config/claude-for-legal/privacy-legal/CLAUDE.md
```

That entry limits the following sweep to files that are new since the previous one.

**5. Expect a dashboard offer on heavy weeks.** The skill instructs Claude to offer a dashboard when a sweep turns up more than about 10 drift findings, meaning places where practice and policy no longer match. You can also ask for it at any time. The offer covers counts by surface (policy clause, PIA, DPA, triage), counts by severity, and a sortable grid that lists each finding with its source artifact and recommended remediation.